`MaxRetries` is the property that sets how many times the Anthropic C# SDK retries a failed Claude API request. Setting it on the client applies the number to that client's calls:

```csharp
using Anthropic;

AnthropicClient client = new() { MaxRetries = 3 };
```

For a single call, set it through `WithOptions`, where `parameters` is a `MessageCreateParams` instance:

```csharp
var message = await client
    .WithOptions(options =>
        options with { MaxRetries = 3 }
    )
    .Messages.Create(parameters);
```